Hours of context review fell away for senior engineers, who received quick summaries and could go straight to validating an analysis. Junior developers, for their part, were guided through complex issues that normally call for extensive system knowledge. Anthropic's Sentry case study attributes both effects to Seer, Sentry's AI debugging agent. In the view of Sentry's Indragie Karunaratne, Seer draws on Claude's ability to pull relevant patterns from multimodal telemetry data with speed and accuracy.